**Our prompt builder moves blocks around freely. Where is a Claude thinking block not allowed to end up?**

Three placements earn a 400 error from the Claude API:

| What the builder does | Result |
| --- | --- |
| Puts a thinking block in a `user` message | 400 error |
| Sets `cache_control` on a thinking block | 400 error |
| Ends the request with a thinking block | 400 error |

One case that looks broken is fine. If `max_tokens` cut a thinking block off, the API accepts it when a `user` message follows. Thinking blocks belong in the assistant message, so have the builder treat the response's `content` as one unit and pass it through unchanged.